The complete parsing example in Anthropic's plugin-settings skill, one of the plugin-dev toolkit's skills for Claude Code plugins, includes a quick exit for a disabled plugin. It runs once the settings have been loaded and validated:

```bash
# Quick exit if disabled
if [[ "$ENABLED" != "true" ]]; then
  exit 0
fi
```

`ENABLED` holds the value of the `enabled` field from the plugin's `.local.md` settings file, or its default.